A graduate student, Halima, is studying how to keep a coding agent on course through hours of work, and how it can learn what a separate deployment pipeline has finished.

The onboarding guide of riv2025-long-horizon-coding-agent-demo, Anthropic's archived AWS re:Invent 2025 demo, names one mechanism for each problem. "Phase completion" is how the agent is incentivized: each phase has a clear deliverable that unlocks the next phase. Halima can read the details in `prompts/system_prompt.txt`.

The second mechanism is `deploy-state`, a parameter in AWS SSM Parameter Store at `/claude-code/infra/deploy-state`. It bridges the CDK deployment, which runs in CI/CD, with the agent's awareness of what is deployed. The two meet after Phase 2a, when the agent pushes its CDK stack and polls `deploy-state` until `status=succeeded` before writing full Lambda handlers.